Lena, a game studio engineer, imagines a set of AI agents balancing a virtual economy with no single agent giving orders. She wonders whether that arrangement has a recognized name and how the agents would decide who does what.

Anthropic's agent architecture guide, "Building Effective AI Agents," calls this a decentralized multi-agent system built on collaborative patterns. The agents are autonomous and communicate peer-to-peer, meaning directly with one another. They negotiate their roles dynamically and solve complex problems through distributed intelligence. The guide notes that such systems are sometimes termed swarm or federated architectures, names that reflect an emphasis on coordination that emerges among the agents instead of control imposed from above. When Lena reads about swarm or federated designs, she is reading about the structure she pictured.